# Code review: error handler for thinking blocks on `claude-sonnet-5-6`

The patch handles the Claude API 400 error "The block is bound to a different conversation", raised when content before a `thinking` block has changed. It retries the request unchanged, then deletes the block named in the error, then sends one request with this body fragment through an SDK's standard Messages method:

```json
{
  "thinking": {
    "type": "adaptive",
    "block_binding": {
      "prefix_mismatch_behavior": "drop_block"
    }
  }
}
```

**Delete the retry.** The history still carries what our code altered, so an identical request cannot succeed.

**Delete the single-block removal.** The error text suggests it, but taking out that one block is not sufficient.

**The JSON is right, the call is not.** `"drop_block"` needs `anthropic-beta: thinking-binding-controls-2026-08-01`. Switch to the beta Messages method and pass the beta. An error that still asks for the header means it did not arrive.

**No concern about adding `thinking`.** Our requests omit that parameter today. `claude-sonnet-5-6` has preserved thinking and thinks adaptively by default, so adding `"adaptive"` here alters nothing else.

**One request is too few.** The setting is per request and the API does not store it. Every later turn of the affected conversation has to include it. Persist it with the saved conversation, because that record keeps the change even after our bug fix ships.

**Keep the scope narrow.** Bridging existing conversations while we fix the cause is a proper use of `"drop_block"`, as is a planned drop after our own summary. Leaving it on to conceal a change we keep making is not. We can stop sending it for a conversation once its invalid blocks have left the history.